"Executor" is the term for the component of a developer's application that drives the browser and produces tool results when Claude Platform's browser use tool is in play. Claude returns calls to member tools, which are individual actions such as `navigate` or `read_page`. The application runs each of those calls against its own browser automation. Anthropic's side runs none of them, so every result that Claude reads comes from work the executor did.